**Q: Someone quoted a 7.7% saving from keep-alive requests on Claude Sonnet 5. Real number?**

It is real, but it covers one case. On August 23, 2026, Anthropic ran an issue-triage job on Claude Sonnet 5 and compared `max_tokens: 1` keep-alive requests, which refresh the 5-minute prompt cache, with the 1-hour cache duration. The results depended on how many turns followed a pause:

- With 5% of turns paused, keep-alives cost 7.7% less.
- With 10% paused, the two cost about the same.
- With a pause of 6 minutes or more before every turn, keep-alives cost more.

Given those results, the setting to use on Claude Sonnet 5 is the 1-hour duration rather than keep-alive requests.